A data notebook assistant introduces an Anthropic-defined server tool on turn five, and that dated tool type needs a beta header of its own. The developer's code attaches the extra header only to the request that introduces the tool, then falls back to its default headers.

That code needs changing. With inline tool definitions in Claude Platform's Messages API, a beta enabled by `inline-tools-2026-09-15` on models such as `claude-opus-5-6`, a `tool_addition` block in a `role: "system"` message can carry a server tool's full definition. Dated tool types keep their own beta headers when defined this way.

If the server tool requires a beta header, send it on every later request in the conversation. In the Python SDK, keep that header's value in the `betas` list of each subsequent `client.beta.messages.create` call.